Claude for Small Business runs in Claude Cowork, the desktop app where Claude works directly with a user's files and connected tools. Setup has four steps. The owner installs the plugin, starts onboarding, connects the tools already in use and picks a task. Onboarding begins either by asking Claude to "help me get set up" or by running this command:

```
/smb-onboard
```